`distinct_connectors_used_count` (user activity, in `cowork_metrics` and `chat_cowork_unified_metrics.sessions`) and each connector's `distinct_user_count` and `unclassified_call_count` (connector usage) share a limitation in the Claude Enterprise Analytics API. For dates before December 14, 2026, they omit most connector use in Cowork cloud sessions, which run in Anthropic-managed environments. A user can therefore show connector calls alongside zero distinct connectors for one day. Those dates are not restated. On December 14 these numbers can rise, and `read_call_count` and `write_call_count` can drop as some calls shift to `unclassified_call_count`. Don't compare totals across that date.